**Timeline: Curative's provider-contracting agent and what was planned next**

Curative is an employer health insurer, and Gwen is the agent it built on Claude to negotiate contracts with providers.

**2025.** Curative signed 2,100 provider contracts over the whole year.

**July 24, 2026.** Fax was added to Gwen. According to Curative, the fax tool more than doubled the agent's win rate, and many providers now print the fax, handwrite on it and fax it back. CTO Isaac Turner described this as "meeting people where they are," noting that providers have email but are really comfortable in fax.

**March to October 2026.** The running total of contracts closed by Gwen rose past 23,000.

**November 10, 2026.** A claude.com article in the "How startups build with Claude" series recorded Curative's position. The company said it had become easier to sign Business Associate Agreements (BAAs), the contracts HIPAA requires before a vendor can handle protected health information. Isaac Turner said Anthropic especially had been very good about releasing HIPAA-compliant versions of its latest services very quickly, which let Curative onboard new technologies fast despite regulation.

**Planned as of that date.** Care navigation was the next area for agents. Curative intended them to extend the reach of the 130 people who guide and coach members.

**Expected by CEO Fred Turner.** He anticipates agents working for providers as well. A large share of claims disputes already appear to be written by agents, and he hopes providers will adopt agents for contract negotiation. "There's a clearing price, and the faster you find the clearing price, everybody can get on with providing care," he said.